**Rolling out External Storage end to end, from setup to retiring workspaces later. At which steps will the Admin API insist on a token?**

By default, every step below is a sensitive action in a Claude Console organization and calls for an access token with the `org:admin` scope. Paths follow `/v1/organizations`.

1. Create it with `POST /external_storage`.
2. Change it with `POST /external_storage/{external_storage_id}`.
3. Activate it with `POST /external_storage/{external_storage_id}/activate`.
4. Set a workspace's External Storage or human review by sending `inference_data_privacy` on `POST /workspaces` or `POST /workspaces/{workspace_id}`.
5. Archive a workspace that has External Storage attached with `POST /workspaces/{workspace_id}/archive`.

Step 4 is stricter: even when an admin allows API keys to perform sensitive actions, a Console Admin API key can't do it, because it doesn't belong to a user or service account.